SEP-1034, the Final Model Context Protocol (MCP) proposal created on 2025-07-22, sets two levels of client behavior for the `default` field in elicitation schemas. Elicitation is how a tool requests information from the user on demand. Clients that support defaults SHOULD pre-populate form fields with them. Clients without that support MAY ignore the field entirely. Since the proposal is a historical record, the current MCP specification and its changelog are the authoritative statement of client requirements.